**About Claude** shows which version of the Claude Desktop app you are running. On macOS, click **Claude** in the menu bar and then **About Claude**. On Windows, click **Help** and then **About Claude**. Once the version number is showing, a click on it copies the number to your clipboard.